If you would like Claude Code to clear safe operations for you and flag the risky ones, you can delegate permission decisions to Claude. Every action is first assessed by classifiers, ahead of execution, and the approval or the flag follows from that assessment. This behavior is called auto mode. The permission mode is not fixed for the session, because Shift+Tab changes it whenever you want.